**Fast mode on Claude Platform: what changes and what stays the same**

Fast mode is an opt-in speed setting for supported Claude models, such as Claude Opus 5.5. It serves the same model through a faster inference configuration and produces up to 2.5x more output tokens per second than standard speed. The extra throughput comes at premium pricing. Intelligence and capabilities are unchanged, so choosing fast mode is a decision about speed and cost, with no quality trade involved.

Two latency measures matter here. Time to first token (TTFT) is the wait before any output appears. Output tokens per second (OTPS) is the rate at which the response is generated. Fast mode improves OTPS and does not target TTFT. It works together with streaming messages, and a streamed response is where the higher OTPS is easiest to see.

How a developer opts in depends on the product:

- In the Messages API, the request carries `speed: "fast"`.
- In Managed Agents, `speed: "fast"` goes on the agent's model object.

Microsoft Foundry is the exception: there a deployment of a dedicated `-fast` model ID sets the speed, and `speed` is omitted.

Data handling does not shift with the setting. Fast mode uses the same Messages API endpoint, just with faster inference, and it is eligible for zero data retention (ZDR). ZDR applies whichever speed is chosen, with restrictions applying to Covered Models.